An `output_config.effort` level is not a translation of an old `budget_tokens` number. In the Claude API, effort controls thinking depth under adaptive thinking (`thinking: {type: "adaptive"}`, supported on Claude 4.6 and later models and Claude Mythos Preview), whereas `budget_tokens` set a token budget under extended thinking. A developer replacing the budget should begin with Anthropic's recommended effort levels, then compare levels on the application's own evaluations and choose from those results.